# Pre-Launch Checklist for a Python Service on the Beta Messages API

Review these settings before shipping a Python SDK service that calls the beta Messages API (`POST /v1/messages`).

1. **Confirm the inference region.** `inference_geo` names the geographic region where inference is processed. Requests that do not specify it fall back to the workspace's `default_inference_geo`, so find out what that default is before omitting the field.

2. **Pick a service tier.** `service_tier` determines whether a request uses priority capacity (if available) or standard capacity. It has two values, `"auto"` and `"standard_only"`.

3. **Check the streaming path.** Passing `stream` as `true` returns the response incrementally as server-sent events, and the SDK hands back a raw event stream. The recommended route in Python, as in the TypeScript and Ruby SDKs, is `messages.stream()`. That method sets `stream` for you and builds the final message from the events.

4. **Inspect fallback thinking settings.** `fallbacks` lists substitute models that the server tries in order when the requested model declines for policy reasons. On models without fallback support, such a list returns a 400 error. Each entry may have a `thinking` field of its own, set to `enabled`, `disabled`, `between_tools`, `adaptive` or `null`. The rules for that field apply with the `server-side-fallback-2026-07-01` beta header, so send it in `anthropic-beta`.

The following body fragment covers items 2 and 4 and leaves the region to the workspace default:

```json
{
  "service_tier": "auto",
  "fallbacks": [
    {"model": "<fallback model>", "thinking": null}
  ]
}
```

Setting the entry's `thinking` to `null` makes the attempt use the thinking `type` that the fallback model uses when a request leaves `thinking` out.